# Lab exercise: a meeting-notes summarizer in Rust with Claude structured outputs

**Goal.** Write a Rust program that sends meeting notes to `claude-opus-5-6` and prints a JSON object that follows a schema you wrote by hand. Structured outputs make Claude's response conform to a JSON schema sent with the request.

**Step 1: imports and entry point.** Bring in `Client`, the request types under `anthropic::types::messages`, and `Value` and `json` from `serde_json`. The call is asynchronous, so `main` carries `#[tokio::main]` and returns `anthropic::Result<()>`.

**Step 2: the schema.** Write it with the `json!` macro and hand it to `JsonOutputFormat::new`. Every object needs `"additionalProperties": false`.

**Step 3: the request.** Wrap the format with `OutputConfig::new().format(format)` and give that to `.output_config(...)`. The Rust SDK names the model `Model::ClaudeOpus5_6`; PHP code can use the string `'claude-opus-5-6'`, and Ruby code `Anthropic::Model::CLAUDE_OPUS_5_6`.

**Step 4: the result.** Call `parse_output()` on the response and bind it as a `Value`. The `#` in the format string produces indented JSON.

```rust
use anthropic::{
    Client,
    types::messages::{JsonOutputFormat, MessageCreateParams, MessageParam, Model, OutputConfig},
};
use serde_json::{Value, json};

#[tokio::main]
async fn main() -> anthropic::Result<()> {
    let client = Client::from_env()?;

    let format = JsonOutputFormat::new(json!({
        "type": "object",
        "properties": {
            "topic": { "type": "string" },
            "owner": { "type": "string" },
            "decision_made": { "type": "boolean" },
        },
        "required": ["topic", "owner", "decision_made"],
        "additionalProperties": false,
    }));

    let prompt = "Summarize these notes: Dana will lead the office move. \
        The team agreed on the riverside building.";
    let params = MessageCreateParams::builder()
        .model(Model::ClaudeOpus5_6)
        .max_tokens(1024)
        .messages([MessageParam::user(prompt)])
        .output_config(OutputConfig::new().format(format))
        .build();
    let response = client.messages().create(params).await?;

    let summary: Value = response.parse_output()?;
    println!("{summary:#}");
    Ok(())
}
```

**Check your understanding.** Which call creates the client? (`Client::from_env()?`.) Which creates the user turn? (`MessageParam::user(prompt)`.) What type holds the parsed reply? (`serde_json::Value`.)